**Q: I run the server behind one of our managed connectors. When people without access click Connect in Claude Desktop, can I show them something more useful than a generic error?**

Yes, if your server answers in the right format. Claude Desktop v6.28899.2 (2026-11-19) improved this error for third-party deployments. When someone clicked Connect on a managed connector's page and the server answered with HTTP 403, the error could show a message from the response, provided the response body was a JSON-RPC error.

That lets you use the JSON-RPC error's message to tell people whom to ask. Any other response body showed the usual error.